Moving an integration from `claude-mythos-preview` to `claude-mythos-5`, `claude-mythos-5-1` or `claude-mythos-5-2` keeps it on a model that can answer according to a JSON schema supplied in the request. Switching to the Fable family does too, provided the choice is `claude-fable-5`, `claude-fable-5-1` or `claude-fable-5-2`. Each of these seven models supports structured outputs, which is the name Claude Platform gives to this stable schema-following feature.